Marta runs procurement at a logistics firm that is about to start building on the Claude API. Her contract checklist has a line for a data processing document, and she has spent an afternoon looking for a standalone file that has to be attached to the deal.

The document she wants is Anthropic's Data Processing Addendum (DPA), which comes with Standard Contractual Clauses (SCCs). It is automatically incorporated into Anthropic's Commercial Terms of Service, so it already forms part of those terms. Marta can view the DPA through the link in the Claude Help Center article about it, then note on her checklist that it sits inside the Commercial Terms.

This applies to commercial products such as the Claude API and Claude for Work. Use of Claude through a third-party platform is governed by that platform's terms of service.